**A Windows PC that stays on an older Claude Desktop version**

If a PC holds on to its existing copy of Claude, its Windows build is worth checking. Machines below build 19041, known as Windows 10 version 2004, remain on whichever Claude version they have. The cutoff was introduced on 2026-10-20, when Claude Desktop v3.1623.0 raised the minimum supported Windows version. That change left the Microsoft Store version as it was.